A junior developer at a fitness-club company finds that the admin screen loads every member at once. His lead asks him to split the list into pages, and he wants to know what it would look like to hand that job to a coding agent instead of collecting snippets.

Anthropic's article on the key benefits of agentic coding uses almost this case. The developer describes the requirement in plain words, such as "add pagination to the user listing API." In the article's account, an agent then finds the relevant endpoint, analyzes the current implementation, and adds pagination logic that follows the project's patterns. It also updates related tests and ensures the changes integrate properly with the existing database queries. The article's point is that the agent carries out the change and doesn't just suggest code snippets.